How do you make sure server-side fallback models get their attempt with Claude Opus 5.6 or Claude Sonnet 5.6? Upload the whole conversation in an ordinary Messages API request, and if your tool runner has a thread enabled, disable it. The reason is that these two models might return the refusal directly, with the fallback models passed over and no error to signal it, when the conversation is stored server-side. That storage feature is message threads (beta, header `message-threads-2026-08-12`), and the request field to leave out is `thread`.